A satellite-imagery company's developer is drafting an email to Anthropic about a beta for an internal scene-labeling helper on Claude Platform on AWS. Different teams have signed up for special access arrangements with Anthropic, and she isn't sure whether they're worth mentioning.

They belong in the email. Enterprise Frontier Safeguards (EFS), in beta, can't be combined with some Anthropic access programs, so a company should tell its Anthropic account team or Anthropic support (https://support.claude.com/en/articles/9015913-how-to-get-support) which programs its organizations use. One combination is allowed: EFS works together with the Cyber Verification Program.

She should gather the program names from each team and list them for all of the company's organizations. Other limits apply as well: EFS is open only to eligible organizations, and an organization with HIPAA readiness turned on can't get it.